**Q: I assume the endpoint receiving webhooks for my always-on agent should scan for prompt injection before it accepts anything. Correct?**

That check belongs later. Anthropic's guide "Building always-on agents" advises that the handler, the endpoint that writes events to the event inbox, should acknowledge events quickly. The reason is that some event sources, such as webhook providers, treat slow responses as failures. The handler can still run lightweight checks before acknowledging. Any deeper verification, with checking for prompt injection as the guide's example, should be done during the run, which is the period when the agent actually works on the event.